**Which RAG setup got 81 of 100 answers right?**

Eighty-one of 100 test questions were graded correct, up from 71% with basic RAG, once summary indexing was combined with Claude-based re-ranking. This combination is called Level 3 in Anthropic's July 2, 2024 Claude Cookbook guide on Retrieval Augmented Generation (RAG), the technique of letting Claude draw on a knowledge base. Claude 3 Haiku wrote the answers in that run, and Claude 3.5 Sonnet acted as judge. Anyone repeating the evaluation with current models should expect a number other than 81%.